A print shop's developer pastes `https://10.0.0.5:443` as the destination for an order system token, and the request to save it fails.

The Claude Tag API (beta, Claude Enterprise only) checks the `allowed_hosts` and `path_prefixes` of a Bundle credential, and stores nothing if it refuses any field. Refused entries are:

- IP addresses, dotless names, hosts with a scheme or port, and a lone `*`.
- Wildcards spanning unrelated owners, like `*.com` or `*.github.io`.
- Hosts that no credential can reach, for example one of Anthropic's own.
- Hosts or wildcards overlapping a block entry for port 443 in any of the organization's Bundles, even one limited to some methods or paths.
- A path prefix of just `/`, or one that lacks a leading `/`.

A bare hostname such as `orders.example.com` has the right form. To cover every path, omit `path_prefixes`.